**Which error messages point to the Zoom Meeting SDK web timeout or browser restriction problem?**

The Zoom plugin for Claude, in its Meeting SDK web reference "Web: Joining Meeting Timeout / Browser Restriction", says that forum threads often report errors like these three:

- "Joining meeting timeout"
- "Your network connection has timed out"
- "Your organization has disabled access to Zoom from the browser"

Two of the messages describe a timeout, and the third describes an organization blocking browser access to Zoom. The reference handles all three with the same questions, root causes and debug steps. It offers them as examples of what people report, so the list is not presented as complete.